**I manage our Claude Enterprise org from scripts and assumed `POST /v1/organizations/spend_limits` would take a group or seat tier as its scope. Am I wrong?**

That assumption doesn't hold. In the Spend Limits API, this endpoint exists to set a per-user override, meaning a spend limit on one specific member, and the only scope type it accepts is `scope.type: "user"`. Defaults at the seat-tier, group, and organization level are configured in claude.ai settings, outside this call. Your scripts can therefore handle individual exceptions, while the broader defaults stay in the settings UI.

The request needs an Enterprise Admin API key that carries the `write:spend_limits` scope. The API is limited to Claude Enterprise organizations and isn't offered to Claude Platform (Claude Console) organizations.